**Q: Our implant is brand new, so there's no long-term data. I assume Anthropic's clinical-trial-protocol skill just sticks to documented risks and stays silent on the unknowns?**

No. The clinical-trial-protocol skill in the anthropics/healthcare repository instructs Claude to acknowledge unknown risks for novel interventions. That acknowledgment belongs under Long-Range Risks in the protocol's risk/benefit assessment, alongside a list of 3-5 potential long-term risks.

For a device like yours, the skill names chronic foreign body reaction, late device failure and long-term tissue changes. Its drug list is different: chronic toxicities (cumulative organ damage), immunosuppression, secondary malignancies and reproductive risks. The result is a preliminary draft, and the skill's README says professional consultation is required.